**We haven't picked a cloud yet. Where can we measure Claude prompts before sending them?**

*My team is comparing AWS, Google Cloud and Microsoft for hosting our Claude app, and knowing prompt size up front matters to our cost planning.*

The feature you want is token counting, which estimates a message's input tokens ahead of the request. It is available for the Messages API with all models on five cloud platforms:

- Amazon Bedrock
- Claude Platform on AWS
- Claude Models on Google Cloud (Anthropic managed)
- Claude Models on Google Cloud (Google managed)
- Microsoft Foundry

One similarly named option differs. Amazon Bedrock (bedrock-runtime) is a separate entry with narrower support: only Claude Opus 4.6, Claude Opus 4.5, Claude Sonnet 4.6 and Claude Haiku 4.5, through Amazon Bedrock's `CountTokens` API.